If a company's revenue sits in cell `C7` of a comparable company analysis, the formula for EV/Revenue (Enterprise Value over revenue) should point to `C7` instead of holding a retyped number. Raw data is never entered twice, and valuation multiples have to draw on the operating metrics section of the sheet. Anthropic's comps-analysis skill, shipped in the market-researcher plugin of the financial-services repository on GitHub, calls this its cross-reference rule and labels it critical.